While tracing how the repository's agents work, a contractor comes across code for matching rules and forcing a first tool. He wonders whether he has to understand it for the deployment he is setting up.

He is looking at `grounding.py`, a module of the `commerce_common` package in Anthropic's anthropics/commerce-agents repository, which contains a shopping agent and a merchant agent built on Claude. The module holds `GroundingRule`, the matchers and `first_forced_tool`.

The condition attached to it settles his question: `grounding.py` is for earlier models only. Whether it matters to him depends on which model his deployment runs. It is one of several parts of `commerce_common` that the package's README marks for earlier models; history compaction and `round_closes_turn` in `turn.py` carry the same marking. If his model is not one of the earlier ones, `grounding.py` is not in use.